**Q: If my brief explicitly asks for a cream background with a terracotta accent, the frontend-design skill still tells Claude to deliver it, even though it lists that look as an AI tell. Correct?**

Correct. The frontend-design skill in anthropics/claude-plugins-official says that where a brief pins down a visual direction, Claude should follow it exactly: "the brief's own words always win, including when it asks for one of these looks."

Cream with terracotta is one of five traits that the skill associates with AI-generated design. It considers all five legitimate for some briefs, while describing them as defaults rather than choices. The restriction applies where the brief leaves an axis free, and there Claude is told not to spend that freedom on one of the defaults.